**WebSearch on Claude apps gateway sessions**

WebSearch is disabled by the Claude Code CLI on sessions that connect through the Claude apps gateway, so server-side web search is not available there. The gateway is a self-hosted service that routes requests to an upstream, meaning a model provider such as Amazon Bedrock or Microsoft Foundry. The CLI can't see which upstream was chosen, which leaves it unable to verify that web search is supported.